**Why the answer seems to stop after four words**

Priya runs a newsletter about company earnings. After she asked Claude to back its answers with references to a PDF, her Python script began printing only "According to the letter, " and nothing more. It reads just the first item of the response.

This follows from how the Claude API structures answers when citations are enabled on a document. The answer is split across several text content blocks. Blocks with claims supported by the document carry a `citations` array, and connecting text comes back as a block without one. The Claude Cookbook's Citations notebook, which uses `claude-sonnet-5-5`, shows this shape (citation fields shortened):

```json
{"type": "text", "text": "According to the letter, "},
{"type": "text",
 "text": "Amazon's total revenue grew 12% year-over-year (\"YoY\") from $514B to $575B in 2023",
 "citations": [{"type": "page_location", "start_page_number": 1, "end_page_number": 2}]}
```

Her script should loop over every block in `response.content` and join the text in order to rebuild the full answer.